Sending improvement suggestions to Voyado is possible through an optional tool that comes with one Claude marketplace plugin. The same plugin lets users ask questions about their Voyado data, analyze performance and build briefs, summaries or dashboards. Its name in the Claude marketplace is Voyado Customer Engagement.